**A client review, minute by minute**

The `/pre-meeting` skill in Anthropic's Claude for Financial Advisors plugin prepares an advisor for a client review. Its template, `skills/pre-meeting/templates/pre-meeting-template.md`, closes with four numbered parts: Planning Opportunities (5), Proposed Agenda (6), Talking Points & Anticipated Questions (7) and Action Items (8). Part 6 proposes a meeting of 30–45 minutes with six items. The default durations add up to 40 minutes, which gives this running order:

- **0:00–0:05.** Welcome & life updates takes the first 5 minutes.
- **0:05–0:10.** Markets in plain English gets 5 minutes.
- **0:10–0:20.** "Your portfolio: performance & positioning" gets 10 minutes.
- **0:20–0:30.** Planning opportunities gets 10 minutes. The prep document's checklist of the same name has seven entries: rebalancing, tax-loss harvesting, Roth conversion, RMD / QCD planning (required minimum and qualified charitable distributions), 529 funding, beneficiary and estate document review, and insurance or liability gaps.
- **0:30–0:35.** Open discussion items get 5 minutes.
- **0:35–0:40.** Action items & next meeting fills the last 5 minutes.

For action items the template supplies a table, headed as a draft to confirm in the meeting:

```markdown
## 8. Action Items (draft — confirm in meeting)
| # | Action | Owner | Due |
|---|---|---|---|
| 1 | | | |
```

A footer ends the document: "Prepared with Claude for Financial Advisors. For internal use; run client-facing excerpts through /compliance before sharing."